Rosa keeps the books for a plumbing supply shop, and every month she logs into three vendor portals and saves each invoice by hand. She wants to hand that chore to Claude, but while installing the browser extension she pauses at the list of permissions and wonders why it mentions downloads.

The extension is Claude in Chrome, available on paid plans (Pro, Max, Ultra, Team, and Enterprise), and `downloads` is one of the permissions required to install and use it. It lets Claude download files from websites and open them when you ask it to save or work with files as part of an automated workflow. Rosa's invoice routine is that kind of request. She grants the permission during installation along with the others. Because Claude acts on websites on her behalf, the extension still carries risk despite its safety classifiers.